After filtering Claude's response down to browser requests, the TypeScript code of a warranty-registration helper still treats each item as any kind of content block. The developer has been silencing the compiler with `as any`.

Anthropic's TypeScript SDK ships beta types for a hand-written browser toolset loop (the toolset is in beta). A type guard on the filter narrows the calls, and the two arrays get explicit types:

```typescript
const messages: Anthropic.Beta.BetaMessageParam[] = [
  { role: "user", content: "Open example.com" }
];
const calls = response.content.filter(
  (block): block is Anthropic.Beta.BetaToolUseBlock =>
    block.type === "tool_use" && block.toolset_name === browser.toolsetName
);
const results: Anthropic.Beta.BetaToolResultBlockParam[] = [];
```

`browser` is the driver, a subclass of `BetaAbstractBrowserToolset20260801`, and `response` comes from `client.beta.messages.create`. A Python version of the helper gets the matching types with `from anthropic.types.beta import BetaMessageParam, BetaToolResultBlockParam` and annotates the lists as `list[BetaMessageParam]` and `list[BetaToolResultBlockParam]`.